To schedule a weekly check-in with four teachers, Ms. Okafor, a school department head, has been emailing proposed times back and forth for days. Claude's Google Calendar connector handles this job. She can ask Claude to find mutual availability across the attendees and then set up a recurring meeting in a slot that works. Claude can view her events and calendars, including shared calendars she has access to, and it can create, update, and delete events. If a fifth teacher joins, Claude can change the attendee list. It also responds to invitations she receives with accept, decline, or tentative. By default, outside Auto mode, Claude asks for her explicit approval before taking each of these actions on her behalf.